Turning a set of transcripts into stored memory is a job that can be handed to an agent through a prompt. Anthropic's claude-cookbooks GitHub repository includes an example template for this kind of memory distillation with Claude Managed Agents, the hosted runtime Anthropic provides for stateful agents that use tools. The wording is distinctive: the agent is told to "Dream over the transcript files listed below" and then to distill what those files show into a memory directory. The template lives at `managed_agents/example_data/memory_distill/prompts/work_request.md`.